One page is the maximum length for a note, on the reasoning that portfolio managers (PMs) and traders will not read beyond it. Within that limit, the format depends on how the note travels: Markdown text suits email or Slack, and a Word document is used if formal distribution is needed. These rules make up Step 4 (Output) of the morning-note skill, which Anthropic publishes in the anthropics/financial-services GitHub repository.